**Can Claude Mythos 5 on Google Cloud take new system instructions partway through a chat?**

*I assumed the system prompt was fixed at the start, or that this was a first-party-only beta.*

The feature you want is mid-conversation system messages, meaning system messages placed later in a conversation. On July 15, 2026, it was listed as available for Claude Mythos 5, along with Claude Fable 5 and Claude Opus 4.8. The platforms named were Claude Models on Google Cloud (Google managed), Claude in Amazon Bedrock, and the Claude API, so it wasn't limited to the first-party API. No beta header was required. If you remember something narrower or different, that July 15 entry was issued as a correction to earlier availability notes.